A 401 from a Workload Identity Federation (WIF) exchange that left no trace in the Claude Console authentication history usually points to a rule ID Anthropic did not recognize. The response will not confirm it: nonexistent rules, archived rules and rules the JWT has no authorization for share one `authentication_error`, so that rules cannot be enumerated. Open the Console, verify that the rule is still unarchived, and compare its ID with the value sent as `federation_rule_id`.